**I do IT for a local government. I assumed Anthropic's deal with the General Services Administration was only for federal agencies, so we'd miss out on the Claude discount. Is that right?**

No, that assumption is mistaken. Under the agreement with the General Services Administration (GSA) that Anthropic announced on October 27, 2026, the 40% discount extends to state, local, tribal, and territorial governments. It covers Claude Enterprise, Claude for Government, and the Claude API. Check how you would be buying, though: when Anthropic announced the agreement, the discount applied to agencies purchasing from Anthropic directly, and Anthropic said it would apply through cloud providers in the coming months.